The first request works and the follow-up is refused. A developer driving a microscope's desktop imaging software copied the reply-building code from another project, and its results still carry that project's toolset label. The IDs match the calls, yet the API won't accept them.

With the computer use toolset (`computer_toolset_20260801`) on the Messages API, a matching `tool_use_id` is only part of a valid result. Each `tool_result` that answers a member tool, such as `left_click` or `type`, must also include `"toolset_name": "computer"`. Leaving the field out gets the result rejected, and so does naming a toolset other than the one on the `tool_use` block. Copy the value from the call itself, for `claude-opus-5-6` or any other model using the toolset:

```json
{
  "type": "tool_result",
  "tool_use_id": "toolu_01WkoTUvSHDzTBu2xnGk8Ep8",
  "toolset_name": "computer",
  "content": [{"type": "text", "text": "OK"}]
}
```